USD 2,800 in deposits from the Petal & Bloom wholesale order appears on the April watch list of a sample March 2024 summary for Cascade Candle Co. Because the order has not shipped, the owner is told that "those aren't revenue until delivery." Deposits that are not yet revenue are called a common blind spot for small businesses, and flagging them is credited as a strength of the worked profit-and-loss narrative in the month-end-prep skill of the Small Business plugin from Anthropic.